**We're building our mobile app in Flutter. I assume Zoom's Video SDK UI Toolkit has a Flutter package like it does for the other platforms?**

It doesn't. The Zoom Video SDK UI Toolkit, Zoom's set of pre-built video chat components, is available on three platforms. Web uses the package `@zoom/videosdk-zoom-ui-toolkit`, iOS uses the repository zoom/videosdk-zoom-ui-toolkit-ios, and Android uses the repository zoom/videosdk-uitoolkit-android-sample. Flutter has no UI Toolkit, and neither does React Native. On those two platforms you use the Zoom Video SDK itself and build a custom UI on top of it.